A librarian-turned-developer is writing a small script that drafts catalogue blurbs with Claude, billed through the library's AWS account. She wants to run it locally without setting up request signing.

API key authentication on Claude Platform on AWS is intended for this kind of local script. She generates a key in the AWS Console and then has two ways to supply it. One is the `ANTHROPIC_AWS_API_KEY` environment variable. The other is passing the key at client creation, which in the Python SDK uses `api_key`:

```python
from anthropic import AnthropicAWS

client = AnthropicAWS(api_key="YOUR_API_KEY", aws_region="us-west-2")
```

If she ports the script, the option name changes by language: `apiKey` in TypeScript and PHP, `APIKey` in Go, `.apiKey()` in Java, `AwsClientOptions.ApiKey` in C#, and `Auth::ApiKey` in Rust.